**Q: I attached a spreadsheet to a conversation in the Claude tab and Claude made a new file from it. Where did both end up? I'm on Claude Desktop on third-party (3P).**

Look in that session's working directory. Every Claude tab session has one, under `local-agent-mode-sessions/` in the application-data directory (the `Claude-3p` folder). Two subdirectories matter for you:

- `uploads/` has copies of the files attached to the conversation, so a copy of your spreadsheet is there. It also has copies of long pasted texts.
- `outputs/` is for the files that Claude creates, including the new one.

The working directory is also where `audit.jsonl` lives. That file is the session audit log, and it covers one task or one Chat conversation.